**Five mistakes to avoid with self-hosted workers in Claude Managed Agents (beta)**

A self-hosted worker claims work items from a queue and handles the tool calls of agent sessions. It can be the `ant` CLI worker, an SDK worker (Python, TypeScript, Go) or your own program.

**1. Planning webhooks around the CLI.** A webhook-triggered worker starts polling when `session.status_run_started` fires, which saves you an idle poller. The `ant` CLI worker can't work this way. Use an SDK worker, and make the webhook endpoint reachable by Anthropic.

**2. Giving custom tools to a CLI worker.** Custom tool support exists in the Python, TypeScript and Go SDK workers and is absent from the `ant` CLI worker.

**3. Writing a tilde in the working directory.** With `workdir="~/workspace"`, the `~` is not expanded by the SDK. Run `echo ~/workspace` and use the full path it prints. This matters mostly on macOS, where `~/workspace` stands in for `/workspace`.

**4. Killing a Python worker's process.** An `EnvironmentWorker` needs its task canceled so that it can stop the in-flight work item and upload changed memory files first:

```python
task = asyncio.create_task(worker.run())
loop = asyncio.get_running_loop()
for signum in (signal.SIGINT, signal.SIGTERM):
    loop.add_signal_handler(signum, task.cancel)
with contextlib.suppress(asyncio.CancelledError):
    await task
```

**5. Building a worker that only runs tools.** A hand-written worker that calls the Environments Work endpoints inherits the SDK workers' duties. Among them are acknowledging each item, sending heartbeats, downloading the agent's skills and stopping the item when it ends. It executes only the calls that the session's permission policy allows, and every result goes back as a `user.tool_result` or `user.custom_tool_result` event.